One platform lists a single API for working with Files API uploads, while the other three list two. On that platform a stored file can be cited by its `file_id` in a `document`, `image` or `container_upload` block of a Messages API request, with any Claude model. Managed Agents, which elsewhere can mount uploaded files in a session's sandbox, has no availability entry there. The platform in question is Microsoft Foundry (hosted on Anthropic).